**The reach of an agent update**

An agent update on Claude Managed Agents (beta) affects new sessions only. After you use one to tighten tools, follow up in three places. Each deployment pins an agent version, so point it at the new version. Any agent naming this one in the `predefined_agents` list of its `subagents` or `workflows` holds the version it pinned and needs its own update. Sessions that already exist need a session tools update, which requires the session to be `idle`.